A test engineer at a travel booking company wants to see how Claude can be wired to a real web browser, and she needs to know where the code for clicking a button or opening a page actually lives before she reads anything else.

Anthropic's claude-quickstarts repository on GitHub contains the Browser Automation Demo, in the folder `browser-use-demo`. It shows how to build browser automation with Claude using Playwright, the browser automation library from Microsoft. Every browser action, including navigate, click, type, scroll and `form_input`, is implemented as a method in one file, `browser_use_demo/tools/browser.py`, and those methods use Playwright's async API. She gets the code this way:

```bash
git clone https://github.com/anthropics/claude-quickstarts.git
cd claude-quickstarts/browser-use-demo
```

She then opens `browser.py` and reads the method for each action. The demo is meant for learning and development only and is not for production use.